**The `anthropic.claude-code` storage directory**

`anthropic.claude-code` is the storage directory of the Claude Code VS Code extension. Deleting it removes your bookmarks and each session's saved permission mode. These commands delete it for a local VS Code window.

macOS:

```bash
rm -rf ~/Library/"Application Support"/Code/User/globalStorage/anthropic.claude-code
```

Linux:

```bash
rm -rf ~/.config/Code/User/globalStorage/anthropic.claude-code
```

Windows PowerShell:

```powershell
Remove-Item -Recurse -Force "$env:APPDATA\Code\User\globalStorage\anthropic.claude-code"
```